**Design note: what to move out of the root CLAUDE.md in Claude Code**

*Context.* Our project-root `CLAUDE.md` loads in every Claude Code session and has grown too large. Splitting it into `@path` imports would tidy it without saving context, since imports load with the importing file. The effective options are trimming content that not every session needs and using path-scoped rules, which are rules files with `paths:` frontmatter that load only when Claude works with matching files.

*Trade-off 1: on-demand files have a size limit.* The per-file limit covers path-scoped rules in the project's `.claude/rules/` or in `~/.claude/rules/`, rules files in a subdirectory's `.claude/rules/`, and any `CLAUDE.md` or `CLAUDE.local.md` in a subdirectory of the starting directory, along with its `@path` imports. For an oversized file, Claude gets the beginning plus a note to fetch the remainder with the Read tool, and the rest is absent from context unless Claude does so. Claude Code didn't apply the limit to these files before v2.1.309.

*Trade-off 2: on-demand files return later after compaction.* Following `/compact`, the root CLAUDE.md is re-read from disk and re-injected. Path-scoped rules and a subdirectory's CLAUDE.md and `.claude/rules/` files load again only on demand, so their instructions can seem lost until that happens.

*Decision.*

1. Instructions that must hold in every session stay in the root `CLAUDE.md`.
2. Guidance for one part of the codebase becomes path-scoped rules, each kept within the per-file limit.
3. An instruction given only in conversation can disappear at compaction, so anything worth keeping is added to `CLAUDE.md`.